A lawyer who has already set up a regulatory practice profile may later need to alter just one setting in it: a regulator being watched, the threshold for what counts as material, or where a feed comes from. Redoing the full cold-start setup interview or hand-editing YAML is unnecessary for that. Anthropic's claude-for-legal GitHub repository handles such single edits through a guided skill in its regulatory-legal plugin, invoked as `/regulatory-legal:customize`.